**My Claude Managed Agent runs in a self-hosted environment. Since web fetch runs inside my sandbox, the environment already limits it, right?**

That premise is wrong. In Claude Managed Agents (beta header `managed-agents-2026-04-01`), `web_search` and `web_fetch` execute on Anthropic's servers, outside the sandbox. A self-hosted environment places no limit on them, and neither does `unrestricted` networking.

One environment type does constrain these tools: a cloud environment whose networking is `limited`. Its `allowed_hosts` list is applied to web search and web fetch as well.

To narrow what the tools reach in your setup, set `allowed_domains` or `blocked_domains` on each tool's entry in the agent toolset's `configs`. Those per-tool lists restrict the tools further, and under `limited` networking they add to the limit from `allowed_hosts`.